The Rust SDK for the Claude API does not include a tool runner. In the Python, TypeScript, C#, Go, Java, PHP and Ruby SDKs, the tool runner is a beta helper that executes tools when Claude calls them, handles the request/response cycle and manages conversation state. Rust programs use the manual tool-use loop instead, in which application code handles tool calls, tool results and the conversation itself.